**Run now (Claude Code Desktop scheduled tasks)**

**Run now** is an action on the detail page of a local scheduled task in Claude Code Desktop. Clicking it starts the task immediately, with no wait for the next scheduled time. It is also how a task with the **Manual** schedule runs, because such a task has no schedule at all. One exception applies: if the task's model requires usage credits on your plan, Desktop can skip its runs, **Run now** included, until you switch the model or choose to continue with usage credits on the detail page.